**The LlamaIndex `Anthropic` class with `claude-opus-5-5`**

`Anthropic`, imported from `llama_index.llms.anthropic`, is the LlamaIndex class that the Claude Cookbook notebook "RAG pipeline with LlamaIndex" (Python, March 1, 2024) uses to make Claude the pipeline's LLM. Its `model` argument picks the model, and the value `"claude-opus-5-5"` selects Claude Opus 5.5. The resulting `llm` object is the language model for the notebook's retrieval-augmented generation (RAG) pipeline.

```python
from llama_index.llms.anthropic import Anthropic
llm = Anthropic(model="claude-opus-5-5")
```